**What a background helper can count on**

Kenji is designing a refactoring subagent for his team's Claude Code setup. He needs to know which tools will still be there when it runs in the background, which is the default for subagents.

A background subagent keeps every MCP tool, and it keeps `SubagentHandback` if it reports through that tool. It also keeps these built-in tools: `Read`, `Grep`, `Glob`, `LSP`, `Bash`, `PowerShell`, `Edit`, `Write`, `NotebookEdit`, `WebFetch`, `WebSearch`, `TodoWrite`, `Skill`, `ToolSearch`, `EnterWorktree`, `ExitWorktree`, `Monitor`, `TaskStop`, `SendMessage`, `Artifact`, `ListPlugins`, `ListSkills`, `SearchPlugins`, `SearchSkills`, and `REPL`.

Kenji's refactorer needs `Read`, `Edit`, `Bash`, and `LSP`, all of which are on the list. One version detail matters for colleagues on older installs: before Claude Code v2.1.280, background subagents couldn't use `LSP`. Most other built-in tools are removed from a background subagent.